# Design note: slow dependencies in Claude Code mod tests

A Claude Code mod may call a model or run a process, and its behavior during a slow answer deserves a test. The `claude-code/testing` kit lets a test create that delay on mock time instead of real time.

**One clock for test and mod.** `mock.clock(on)` gives the test a clock that only the test moves. Passing `{ now: 5000 }` starts it at 5000 milliseconds instead of `0`. What the test reads from `clock.now()` is what the mod's `$.clock.now()` resolves to, so both sides agree on the time.

**Delay belongs in the stub.** A stub is a function passed to `on` that answers a mod's call in Claude Code's place. Awaiting `clock.sleep` inside it postpones the answer until the test has advanced the clock by enough. This TypeScript stub imitates a slow `$.process.run`:

```typescript
const clock = mock.clock(on, { now: 5000 })
on('process.run', async ($, e) => {
  await clock.sleep(2000)
  return { value: { exitCode: 0, stdout: 'done', stderr: '' } }
})
```

The answer arrives once the test has moved time that far, for example with `clock.advance`. A slow model is simulated the same way, by sleeping in the stub for `$.model.complete`.

**Promise outcomes are checked directly.** When a test holds a promise and cares how it settles, it places `.resolves` or `.rejects` straight after `expect(...)` and awaits that line:

```typescript
await expect(promise).rejects.toThrow()
```

`.resolves` occupies the same position for a promise that should succeed.